**So we updated Claude Desktop on 3P to 19.9903.0, and suddenly every plugin from our gateway-hosted marketplace showed up on people's machines. We only marked two in `marketplace.json`. What happened?**

Look at the configuration entry. If it's an unpinned `url` marketplace set to `"auto_install"` or `"required"`, served from your inference gateway's or bootstrap server's origin, and that origin isn't on a public host, this is expected. Before 19.9903.0 such an entry behaved as `"available"` until pinned. After the update, the entry's value takes effect and the whole marketplace installs, regardless of which plugins `marketplace.json` marks.

For devices that haven't updated yet, set the entry's `installationPreference` to `"available"` first. That value is also the one under which the per-plugin marks in `marketplace.json` apply.